`previous_message_not_found` is one type of `diagnostics.cache_miss_reason`, the prompt cache diagnosis returned by the Claude Messages API. It means the API doesn't have a stored record of the request that `diagnostics.previous_message_id` references. This type is not evidence that the current request changed. The object holds only its `type`, with no `cache_missed_input_tokens` estimate:

```json
{
  "type": "previous_message_not_found"
}
```